**Question guide: investigating one member's limit with `anthropic_beta_effective_spend_limits`**

An administrator who finds a member's spend limit higher than expected can check it with the `anthropic_beta_effective_spend_limits` data source in the Anthropic Terraform provider, which is in public beta. The data source returns rows in a read-only list called `items`.

```hcl
data "anthropic_beta_effective_spend_limits" "member" {
  user_ids = ["user_..."] # replace with the member's tagged user ID
}
```

**How is the report limited to this member?** The `user_ids` argument shown above takes tagged user IDs. Up to 100 entries are allowed, and an empty list matches nothing.

**Was the limit raised automatically?** A non-null `auto_raise` shows that it was. The attribute is `null` unless the row's `source` is the member's own per-user limit (type `user`) and that limit has an automatic raise.

**Which request caused the raise?** Read `auto_raise.spend_limit_increase_request_id`. It holds the tagged ID (`slir_...`) of the spend-limit increase request whose automatic approval set the limit.

**Why is the limit still high when `expires_at` has passed?** The field `auto_raise.expires_at` is an RFC 3339 datetime marking the start of the limit's next period, when the raise expires. Anthropic reverts the limit some time later, and the raised amount remains until then, so a past datetime is an expected state.

**What can appear under the row's `scope`?** It has seven nested attributes, namely `organization`, `organization_service`, `rbac_group`, `seat_tier`, `usage_tier`, `user` and `workspace`.